Sixty seconds is how long the `post-session` hook gets by default whenever a session ends on a Claude Code self-hosted runner, and that includes sessions ending because the runner is shutting down. When the hook script needs a different budget, pass seconds to `--post-session-hook-timeout-sec`, or milliseconds to the variable shown here. Self-hosted environments, where a runner executes Claude Code cloud sessions on your machines, are a public beta open to Team and Enterprise plans.

```bash
# 120 seconds
export SELF_HOSTED_RUNNER_POST_SESSION_HOOK_TIMEOUT_MS=120000
```